MCP `headersHelper` came under tighter rules in Claude Code 2.1.238. When it is in a project `.mcp.json`, that folder's trust dialog must have been accepted. The same requirement covers inline MCP servers in project or `--add-dir` agent files, and it holds under `claude -p` as well. A `headersHelper` from a project `.mcp.json`, a plugin or an agent file runs without inherited credential environment variables. Helpers at user, managed and claude.ai scope now run from the Claude config directory.